Every turn stays in the history when a Go program uses the beta tool runner for the Claude API. The assistant message and tool results are always appended, and changing a parameter does not suppress that step, which sets Go apart from the other SDKs. What a Go loop can do is adjust the upcoming request, for example by allowing 2048 output tokens. The change is made between `NextMessage(ctx)` calls on the runner's public `Params` field:

```go
runner.Params.MaxTokens = 2048
```